**Reference card: four IDs in the Claude Tag API and where each one goes**

The Claude Tag API (beta, Claude Enterprise organizations only) configures Claude Tag, the feature that lets people mention Claude in Slack channels. A script handles two families of identifiers: those that Slack assigns and those that the API assigns.

| ID | Example | Assigned by | Where you find it |
|---|---|---|---|
| Slack workspace ID | `T01ABCD2EFG` | Slack | `slack.workspace_id` on a listed workspace |
| Slack channel ID | `C05HJKL6MNP` | Slack | The channel's details in Slack |
| API workspace ID | `slws_011CZkZnWa7xPc3uJfZe5LgT` | The API | `id` on a `slack_workspace` object |
| API channel ID | `slch_011CZkZmRt4vNq8sHbYw2KdX` | The API | `id` on a `slack_channel` object |

With the Python SDK, listing workspaces shows both workspace IDs side by side. The client takes its key from `ANTHROPIC_API_KEY`, and the loop requests further pages on its own.

```python
client = anthropic.Anthropic()

workspaces = client.beta.organization.claude_tag.slack_workspaces.list()
for workspace in workspaces:
    print(f"{workspace.id}: {workspace.slack.workspace_id}")
```

Channel setup takes the two Slack IDs and returns the API's channel ID:

```python
channel = client.beta.organization.claude_tag.slack_channels.create(
    slack={"workspace_id": "T01ABCD2EFG", "channel_id": "C05HJKL6MNP"},
    settings={"instructions": "Answer in the language of the question."},
)
print(channel.id)
```

Be careful when the channel has been set up before. In that case the call overwrites whichever settings are in the request and leaves the remaining ones as they were.

From then on, a change to the channel's Claude Tag settings is addressed with the `slch_` value. Slack's channel ID is not the one to send for that purpose.